**Workflow runs paused on `budget_reached`. How do I get them moving again?**

Raise the session's budget or remove it. In Claude Managed Agents, either change resumes the workflow runs that the budget paused. (A run is one execution of an agent-written program that coordinates many agents; dynamic workflows are in beta.)

Two exceptions apply. If the session's usage includes a model that has no list price, a higher budget won't resume the runs, and removing the budget is the only way. And if a `user.interrupt` also paused the runs, the budget change doesn't resume them. In that case, raise or remove the budget first, because a `user.message` returns 400 until you do, then send a `user.message` asking the agent to continue its runs.